**Self-test: Claude Opus 5.6 on the Claude API**

**1. A PHP developer and a C# developer both want to set effort and the token limit. Which names does each use?**
PHP, like Java, uses `outputConfig.effort` and `maxTokens`. C#, like Go, uses `OutputConfig.Effort` and `MaxTokens`. These correspond to the API fields `output_config.effort` and `max_tokens`.

**2. A request to Claude Opus 5.6 sets no effort level. Which one applies?**
It runs at `medium`, the default. Effort is the main control for the amount of thinking, and a level doesn't give the amount it gave on Claude Opus 5.5. Testing several levels, `low` included, on quality, tokens and cost per task shows which one fits.

**3. A coding agent's response contains `thinking` blocks with no text where longer status reports were expected. Is that a fault?**
No. Claude Opus 5.6 returns updates longer than a sentence or two as progress-update `thinking` blocks, and these are empty by default.

**4. How do those blocks get text, and does that expose the model's reasoning?**
Send this with the `thinking-display-updates-2026-08-18` beta:

```text
thinking: {"type": "adaptive", "display": "updates"}
```

Each progress-update block then carries a summary of its update. The reasoning remains hidden.

**5. A system prompt tells Claude Opus 5.6 to keep tool outputs small and search terms narrow. Is the saving free?**
It has a price. Anthropic's suggested wording cut needless research and lowered cost by 10–33 percent on document and research tasks in its testing, while web research and workflow evaluation scores dipped slightly. Quality should be checked on your own tasks, and the instruction isn't recommended for coding.